Claude Code, Anthropic's agentic coding tool, can be used in three places according to the README of the anthropics/claude-code repository. The first is the terminal, which is where the tool is described as living. The second is an IDE (integrated development environment). The third is GitHub, where a developer uses it by tagging @claude.